Landscape designers upload garden photos along with long plant catalogs and client notes, and the developer of their planning tool wants one request to consider everything together. He also hopes the model can return a drawing of the finished garden.

Claude Opus 4.6 handles the first wish but not the second. It accepts text and images as input, so photos, catalogs and notes can travel together. Its context window, the amount of content it can work with in a request, is 1M tokens. Its output is text only, so it can write a planting plan or describe a layout but does not produce a picture.

The written plan has a ceiling as well. On the synchronous Messages API, Claude Opus 4.6 outputs at most 128K tokens. A higher limit of 300K tokens exists only on the Message Batches API, as a beta.